"Why are there no new findings since Thursday?" asked the lead engineer at a game studio, where coding agents edit build scripts and touch internal systems. The agents had been busy on the studio's self-hosted Claude Managed Agents server, yet the daily review of their behavior appeared never to have happened.

The review comes from risk detection: the server sends each new or changed session and the agent's setup to Claude, which returns findings. A check that didn't run is one of the problems that risk detection troubleshooting helps fix, and the guide is at https://platform.claude.com/docs/en/managed-agents/self-hosted/risk-detection/troubleshooting.

To start a check right away, the engineer can click **Run check** in the console on the server. Reviews are calls to Claude Haiku 5.5 through the organization's inference provider and are billed to the organization. Some servers can't run risk detection at all, and checks skip very large sessions.